# Five wrong assumptions about the EFS storage setup on Amazon S3

Under Enterprise Frontier Safeguards (EFS), in beta, customer-owned storage keeps Sealed Safety Data in a bucket in your own cloud account. A setup file creates the AWS resources, and **Test setup** in the Claude Console checks them.

**"Registering the bucket through the Admin API avoids the Console."** The file and its commands, with your values filled in, still come from there. An Organization Admin selects **Organization** at the top of the Data retention page, clicks **Finish setup** beside the bucket, and stops at **Create in AWS**. Resources created another way are fine if they match the file.

**"The Console user has to run the file."** Another person can run it in AWS. Send them the file and commands from the **Connect storage** dialog, and click **Test setup** when they are done.

**"The Terraform file can join our existing project folder."** Terraform loads every `.tf` file in a folder, so use an empty one. You need Terraform 1.5 or later and AWS provider version 5 or 6. Confirm the bucket's account first with `aws sts get-caller-identity`.

**"The folder is disposable after the apply."** With no backend block in the file, Terraform stores its state in the folder. Keep everything, including `terraform.tfstate`, `.terraform/`, and `.terraform.lock.hcl`. Lost state makes the next apply fail at the bucket until you restore it or run `terraform import` for the resources.

**"A setup with fixed role names should move to the seven-role file."** If it passed **Test setup** with roles such as `anthropic-efs-ingest`, leave it and its storage destination alone. Applying a seven-role file in its Terraform folder deletes those roles and cuts off Anthropic's access.